Unchecked calls are what you get from the shortest agent toolset declaration in the Claude Managed Agents beta:

```python
{"type": "agent_toolset_20260401"}
```

This Python entry enables the toolset, and since it names no permission policy, `always_allow` applies. The same entry on Amazon Bedrock receives `auto`, falling to `always_ask` if `auto` is unavailable. To choose the policy yourself, add the optional `default_config` field with a `permission_policy` inside it.